Stored credentials call for suitable file permissions, encryption at rest and secrets management, whether they sit in the `tunnel-data/` directory of a Docker Compose setup or the credentials Secret of a Helm setup. Certificates should be rotated regularly, and at once when compromise is suspected. Gateway images, pinned by SHA256 digest, should be updated promptly, and logs should trigger alerts on warnings, errors and unusual patterns. The gateway's `allowed_ips` CIDR ranges, the network access of the gateway and cloudflared, and what each MCP server exposes should all stay minimal. These are recommended practices for running MCP Tunnels, currently in private beta.